**Google Cloud keeps refusing parts of my `terraform apply` for the Enterprise Frontier Safeguards bucket. How do I tell which fix applies?**

Look at what was refused. These cases cover the Terraform setup file for customer-owned storage (Enterprise Frontier Safeguards, beta) on Google Cloud Storage:

- If the project is new and Google Cloud refuses a grant or the bucket, wait 10 minutes.
- If it refuses a grant to an Anthropic account or to Cloud Storage, allow the accounts.
- If an organization policy refuses the encryption key or the bucket, check your other policies.

Each fix ends with applying again. For a failure that has no documented fix of its own, rerun the apply from the same folder, passing the same values.